The base `anthropic` package, which is the Anthropic Python SDK, ships all six platform client classes. Five of them need extra dependencies from a pip extra, and the Microsoft Foundry client needs none.

| Class | Extra dependencies |
| --- | --- |
| `AnthropicVertex` | `pip install "anthropic[vertex]"` |
| `AnthropicBedrockMantle` | `pip install "anthropic[bedrock]"` |
| `AnthropicBedrock` | `pip install "anthropic[bedrock]"` |
| `AnthropicAWS` (beta) | `pip install "anthropic[aws]"` |
| `AnthropicGoogleCloud` (beta) | `pip install "anthropic[google_cloud]"` |
| `AnthropicFoundry` | None |

Each class is imported directly from `anthropic`, as in `from anthropic import AnthropicFoundry`.